Testing at a small accounting software company covers two products: an installed desktop program and a customer web portal. The QA engineer's recorded click scripts break whenever a button moves, and she would like Claude to walk through both products in their place.

Claude Platform has a separate tool for each environment. The computer use tool controls desktop computer environments with the Messages API, so it matches the installed program. The browser use tool lets Claude navigate, read, and interact with webpages, so it matches the portal. With the browser use tool, the browser is one that the developer runs, which means the engineer supplies and operates it herself.

The deciding question for each test is where the work happens. Steps inside a desktop application call for the computer use tool, and steps confined to webpages call for the browser use tool.